**Q: What is Quality Supervisor? I came across the name in the Claude marketplace.**

Quality Supervisor is a plugin listed in the Claude marketplace at claude.com/marketplace/plugins/quality-supervisor. Its listing describes it as "Agentic QA quality-intelligence for Qase", where QA stands for quality assurance. The plugin analyzes the testing work in a Qase project, such as its test cases and test runs.

Two points in the listing explain how it is set up. The plugin is driven through the Qase MCP server, and Qase is the system of record, meaning the authoritative home of the test data. Its analyses include coverage gaps, failure triage, flakiness and release readiness.